On her first day, Noor opens a terminal, runs `claude`, and finds a screen titled **Sign in to your organization's gateway**. Nobody gave her a key, so she starts writing a ticket to ask for one.

She doesn't need a key. Her company routes Claude Code through an LLM gateway, a server that forwards requests to a model provider, and has set up company sign-in. This option requires Claude Code v2.1.347 or later and lets developers use their company accounts instead of a gateway key.

Noor presses Enter on the screen and signs in on the page that opens in the browser. If she sees the message `You are not signed in to your organization's gateway`, the remedy is also her company account: inside a session, she runs `/login`. Afterward, the `Gateway sign-in` line in `/status` names her account.